**Delete External Key (Anthropic beta Organization API)**

Delete External Key removes an external key config. It is part of Anthropic's beta Organization API and uses the HTTP `DELETE` method, with the config identified by its ID in the path:

```
DELETE /v1/organizations/external_keys/{external_key_id}
```

Get External Key and Update External Key share this path, using `GET` and `POST` respectively.